**Q: Can an authorization server for MCP support only confidential clients and skip public ones?**

No. The Model Context Protocol (MCP) authorization specification, version 2026-07-28, states that authorization servers MUST implement OAuth 2.1 with appropriate security measures for both OAuth client types, confidential and public. The authorization server is the component that issues the access tokens an MCP client presents to a protected MCP server. Covering one client type is not enough to conform, and the protocol has to be OAuth 2.1; the specification references the IETF draft draft-ietf-oauth-v2-1-13. This applies to MCP authorization over HTTP-based transports, and authorization as a whole remains optional in MCP.